**The code execution container as the home of Skill output**

The code execution container is where an Agent Skill creates a document and saves it as a file. The Claude Messages API response points to that file with a file reference containing a file ID. Two steps remain before the document is in hand. First, extract the file ID from the response. Second, download the file through the Files API. With the Python SDK, `client` as the SDK client and the extracted ID stored in `file_id`, the second step is:

```python
file_content = client.files.download(file_id=file_id)
```